**Q: My cloud session says my work "can be lost soon." Aren't cloud sessions permanent storage? That's half the reason I use them.**

They aren't permanent storage. A Claude Code cloud session runs in an environment that can expire, and unpushed work and files in the session can be lost when it does. Claude Code warns with one of two messages:

```
Work in this session that isn’t pushed can be lost soon
Files in this session can be lost soon
```

The first message concerns work that hasn't been pushed, so push the changes you want to keep before the environment expires. The second concerns files in the session, so get a copy of anything you need out of the session while it is still available.